Amazon Bedrock responses come without a `request-id` header, so from v2.1.282 Claude Code reads the server's request identifier from the `x-amzn-requestid` header in that case. Responses that do have `request-id` supply it directly. Either way, the ID is attached to seven OpenTelemetry event types whenever one of the headers is present: `api_request`, `api_error`, `api_refusal`, `assistant_response`, `api_response_body`, `tool_result` and `tool_decision`. The attribute that holds it is `request_id`.